Every quote that a roofing estimator app produces must be checked by a more capable model before the final figures are written. The developer has been repeating "always ask for review" in the system prompt and hoping it works.

The app uses the advisor tool on the Claude Messages API (beta, header `advisor-tool-2026-03-01`), which lets the executor model handling the request consult a higher-intelligence advisor model. To require the consultation on a given request, name the advisor in `tool_choice`. In Python, this argument goes to `client.beta.messages.create()`:

```python
tool_choice={"type": "tool", "name": "advisor"}
```

Java and PHP spell the parameter `toolChoice`, while C# and Go use `ToolChoice`.

Two setups fail with `400 invalid_request_error`. One is an executor model that rejects forced tool use. The other is a request with manual extended thinking, `thinking: {type: "enabled"}`, in place of adaptive thinking.